**Why a design or a staged send may be unavailable**

Sometimes Claude reports that it can't generate a design or stage a send, and suggests another way to get the job done. One cause is the subscription level in the connected tool, since those features may call for a higher tier there. Telling the user about the gap and proposing a workaround is how skills behave in Claude's Small Business plugin, offered on Pro, Max, Ultra, Team and Enterprise plans.